**I want a lookup tool where the caller gives either an ID or a name. Has anyone shown that pattern for MCP?**

The demo tool `find-by-id-or-name` shows it. It was added to the `everything` server to demonstrate SEP-2106, the Model Context Protocol (MCP) proposal created on 2026-01-06, and it illustrates flexible input patterns by accepting either `id` or `name`. It is on the branch `olaservo/servers@sep-834-json-schema-2020-12` and in the npm package `@olaservo/mcp-server-everything-sep834@1.1.0-sep834.1`.

Under SEP-2106, a tool's `inputSchema` (the JSON Schema for its arguments) keeps `type: "object"` but allows additional properties, including the composition keywords `anyOf`, `oneOf` and `allOf`. Clients that predate the proposal may fail to validate schemas using such keywords. SEP-2106 is Final and kept as a historical record; the current MCP specification holds the authoritative requirements.